A cost figure for October 1 can keep moving until about November 7. Late-arriving events and reconciliation can revise a value up to roughly 7 days past the close of the calendar month that contains the usage. New data typically comes in on a 4-hour refresh cycle. This timing applies to the legacy Claude Enterprise cost report, `GET /v1/organizations/analytics/cost_report`, which requires a Claude Enterprise plan and a key with the `read:analytics` scope.